Some users cannot add plugins to Claude Cowork right away because an admin manages them. That does not block a sales pipeline review. Claude Academy's prompt, which asks Cowork to score each open opportunity, explain the at-risk deals in one line each and write a manager-ready review doc, still works on its own. The step that can be skipped in this situation is adding the Sales plugin, the package that ships with `/pipeline-review`.